**Test plan: four scenarios for a Claude Managed Agents client**

Target: a Python service that drives Claude Managed Agents sessions (beta header `managed-agents-2026-04-01`) through `client.beta.sessions.events`.

**T1. State after going idle.** Have the agent install a package and create a file, wait for `session.status_idle`, then continue the session the next day. Expect the earlier conversation to be present, because history stays until the session is deleted. Expect the package and file too, because the sandbox is checkpointed in full when the session goes idle. This test is valid only within 30 days of the sandbox's creation, which is how long sandbox state is preserved.

**T2. Interrupt acknowledgment.** Send `{"type": "user.interrupt"}` mid-task. The send call returns once the event is queued, which can be before the agent stops. The client passes if it does not report "stopped" while the session is `running` and the interrupt's `processed_at` is `None`. Ports of this test read `processedAt` in Java and PHP and `ProcessedAt` in C# and Go.

**T3. Confirmation without an idle event.** Use a session with async tools, where the agent can continue while a call waits, and repeat with a workflow run open. Trigger `agent.tool_use`, `agent.mcp_tool_use`, and `agent.custom_tool_use` events whose `evaluated_permission` is `ask`, meaning the call needs your approval. Such a call can wait while the session stays `running`. The client passes if it sends `user.tool_confirmation` in response to the tool call event. It fails if it waits for `session.status_idle`.

**T4. Call closed during approval.** Show a person the approval prompt for a custom tool call. Before they answer, interrupt the session or deny the call from a second client, then let them approve. A simple loop that branches on `evaluated_permission`, confirms, and runs the tool still executes it even though the call has closed. Record that execution as a failure.